A wealth adviser who asked Claude for a write-up of a company's quarterly results wants to know what he will receive. Step 16 of the earnings-analysis skill in Anthropic's anthropics/financial-services repository tells Claude to deliver a DOCX file with this name pattern:

```
[Company]_Q[X]_[Year]_Earnings_Update.docx
```

All PNG/JPG chart files come with it for reference, and an updated XLS model is optional, included if one is maintained. The skill also supplies a template for a brief summary. It states the result as BEAT / INLINE / MISS, with revenue and EPS lines, then three key takeaways. Updated fiscal-year revenue and EPS estimates appear beside the prior ones. The rating is shown as MAINTAINED / RAISED / LOWERED, and the new price target appears with the prior target and upside. The repository says these drafts are for review by a qualified professional.